**Limiting network and file access for shell commands in Claude Desktop**

An administrator who wants to restrict what shell commands can do in a Claude Desktop Code session works with two separate sandboxes. Limits on the network come from a network sandbox, which is produced by the setting `allowedEgressHosts`. Limits on the filesystem come from a filesystem sandbox, whose setting is `allowedWorkspaceFolders`. If the sandbox on a device differs from what Claude Desktop supplied, Claude Code managed settings are one place to look, since they can replace it and other policy values.